Before upgrading a hotel chain's guest-messaging backend to a Claude 4.7 model, an engineer searches every repository for `budget_tokens`. The search finds nothing, yet staging returns 400 errors from the Claude API.

The search missed the thinking parameter because its spelling depends on the SDK language:

| SDK | Spelling |
| --- | --- |
| Java | `budgetTokens` |
| PHP | `budgetTokens` |
| C# | `BudgetTokens` |
| Go | `BudgetTokens` |

The chain's booking site is written in PHP and its front-desk service in C#, so the engineer needs to look for `budgetTokens` in the first and `BudgetTokens` in the second. Claude 4.7 and later models return a 400 error for the parameter under any of these names. Each occurrence should be removed and the code moved from extended thinking to adaptive thinking, where effort sets the thinking depth.